**Drill: derive the environment variable for a Claude Managed Agents server setting**

Most agent identity, egress gateway, and MCP settings of a self-hosted Claude Managed Agents server have a matching environment variable. To form its name, write the key in uppercase, turn each dot into two underscores, and put `CMA_` in front. Underscores inside a name stay single, so `agent_identity.published_key_files` becomes `CMA_AGENT_IDENTITY__PUBLISHED_KEY_FILES`.

Work out the variable for each description, then check it.

1. The key management service that holds the agent token signing key, `aws_kms` or `gcp_kms`. The key is `agent_identity.kms_key.provider`, so the variable is `CMA_AGENT_IDENTITY__KMS_KEY__PROVIDER`.
2. The signing key within that service, required with the provider: an ARN for `aws_kms`, or one key version's resource name for `gcp_kms`. The answer is `CMA_AGENT_IDENTITY__KMS_KEY__KEY`. The `kms_key` pair takes the place of `key_file` or `key_secret`.
3. The path to the key that the egress gateway presents to the server. `egress.gateway_key_file` gives `CMA_EGRESS__GATEWAY_KEY_FILE`.
4. The path to the PEM certificate of the gateway's certificate authority. `egress.ca_cert_file` gives `CMA_EGRESS__CA_CERT_FILE`. An enabled gateway requires this setting and the previous one.
5. The server's second listener, reserved for the gateway, which defaults to `:8410` on every interface. `egress.gateway_listen` gives `CMA_EGRESS__GATEWAY_LISTEN`.
6. The required `host:port`, with no default, where sandboxes reach the gateway's proxy port. `egress.gateway_proxy_address` gives `CMA_EGRESS__GATEWAY_PROXY_ADDRESS`.
7. The receivers that can get an agent token, `agent_identity.direct.audiences`. This one has no variable. It is file only, and so is `mcp.private_hostnames`.

On Docker Compose, don't set a variable for a setting that belongs in `compose.config.yaml` unless the setup instructions for that feature tell you to.